The `org:admin` scope is what an OAuth access token must carry to call `POST /v1/organizations/workspaces/{workspace_id}/service_accounts`, the beta Claude API endpoint that adds a service account to a workspace. A token with this scope has two possible origins. One is a workload identity federation rule, and the other is this command:

```bash
ant auth login --scope org:admin
```

An Admin API key cannot stand in for the token.